**`increaseRequests.approve` and `increaseRequests.deny` (Anthropic TypeScript SDK)**

`approve` and `deny` on `client.organization.spendLimits.increaseRequests` decide a spend limit increase request. Each takes the request's ID followed by a parameters object. `approve` POSTs to /v1/organizations/spend_limit_increase_requests/{spend_limit_increase_request_id}/approve and returns an `IncreaseRequestApproveResponse`. `deny` POSTs to /v1/organizations/spend_limit_increase_requests/{spend_limit_increase_request_id}/deny and returns a `SpendLimitIncreaseRequest`.

```ts
client.organization.spendLimits.increaseRequests.approve(spendLimitIncreaseRequestID, { ...params })
client.organization.spendLimits.increaseRequests.deny(spendLimitIncreaseRequestID, { ...params })
```